**Q: I'm building a multi-turn chat with Claude on Bedrock. Do I need to convert the reply into some other shape before including it in the next request?**

No conversion is needed. The assistant message that Amazon Bedrock returns follows the exact same format as your user message, a role plus a content list, and only the role differs. You build a longer conversation by alternating user and assistant messages across chained requests.

This Python example assumes `client` is a boto3 Bedrock Runtime client and uses the Claude Haiku 4.5 inference profile:

```python
model_id = "us.anthropic.claude-haiku-4-5-20251001-v1:0"
first = {"role": "user", "content": [{"text": "Define quantum computing"}]}
response = client.converse(modelId=model_id, messages=[first])

assistant_message = response["output"]["message"]
follow_up = {"role": "user", "content": [{"text": "Explain it more simply."}]}

response = client.converse(
    modelId=model_id,
    messages=[first, assistant_message, follow_up]
)
```